`context_management` is the request parameter that holds the compaction edit in the Claude TypeScript SDK. Its `edits` array takes `{ type: "compact_20260112" }`, and the request also lists `"compact-2026-01-12"` in `betas`. Compaction, which summarizes earlier context server-side at a default trigger of 150K input tokens, is in beta, so the call goes through `client.beta.messages.create`. It works on Fable / Mythos 5/5.1/5.2, Opus 4.6+ and Sonnet 4.6+.

```typescript
const response = await client.beta.messages.create({
  betas: ["compact-2026-01-12"],
  model: "claude-opus-5-6",
  max_tokens: 16000,
  messages,
  context_management: { edits: [{ type: "compact_20260112" }] },
});
```